**Does single-agent-loop-kit include any recorded output from actually running its support-desk runbook? I'd like to see what a result looks like.**

Yes, in the support-desk example's `example-run/` directory. It holds two real runs of the runbook, with the plan, results, traces and diff. One run covers a fold, which in Anthropic's single-agent-loop-kit means turning a subagent into a skill and tools in the main agent. The other, in the `as-tool/` subfolder, covers a subagent that is called as a tool. Like the example's answer key, this directory is meant to be read after you have done the audit, not before.